**Q: I already had a bunch of product pages open before starting Claude in Chrome. How do I get Claude to work with those, and how can I tell which tabs it's active in?**

Drag the open tabs into Claude's designated tab group, the set of browser tabs that Claude in Chrome works in. A banner highlights the group of tabs that Claude is active in, so you can see at a glance which ones are included. Claude can read and work across all tabs in that group simultaneously, with no tab-switching required. For a product comparison, that means you can drop in the pages you were already browsing and ask for the table.